The MCP Tool Annotations Interest Group draws two boundaries around neighboring topics in the Model Context Protocol (MCP). Changes to tool discovery, invocation or lifecycle are out of scope when they do not relate to annotations. Resource-level annotation work, although related, is tracked separately, with one exception: it is not excluded when it directly intersects with tool annotation design.